A recipe website shows a live log while its assistant drafts a weekly meal plan. The first lines of activity are sometimes missing from that log. The PHP code posts the request, then connects to listen for progress.

The order is the problem. A Claude Managed Agents session's event stream only delivers events that occur after it opens, so anything emitted between the send and the connection never arrives on it. The fix is the stream-first pattern: open the stream, then send the `user.message` event. With the PHP SDK's beta session methods:

```php
$streamingClient = new GuzzleHttp\Client(['stream' => true]);

$stream = $client->beta->sessions->events->streamStream(
    $session->id,
    requestOptions: ['transporter' => $streamingClient],
);
$client->beta->sessions->events->send(
    $session->id,
    events: [
        [
            'type' => 'user.message',
            'content' => [['type' => 'text', 'text' => 'Draft a weekly meal plan']],
        ],
    ],
);
```

Because the stream is already open when the message lands, the events that the message triggers are delivered on it.